**A rejected follow-up after the server was updated**

An inventor is deep in a prior-art search with a patent-research assistant whose conversation history includes Claude's thinking blocks. The patent database vendor deploys a new version of its remote server, and the inventor's next message comes back as a 400 error, although the app itself hasn't changed.

This is a known risk with the Claude API's MCP connector (beta), which connects the Messages API to remote Model Context Protocol (MCP) servers. If a server's tool list isn't pinned and it changes, the request that follows can fail the prefix check on thinking blocks and be rejected with a 400.

Pinning the list, a beta capability, prevents the shift. Use `mcp-client-2026-09-15` or `mcp-client-2026-11-21` as the request's one MCP beta header, since `mcp-client-2025-11-20` has no pinning. Then either return each assistant message unchanged under the same header, or copy the `mcp_tool_listing` block's `tools` into the server's `mcp_toolset`.